**Q: I'm assuming Blast Radius for Claude Code needs no package install or env vars, since it's such a small mod. Is that right?**

Yes. Blast Radius, the Claude Code mod that holds risky shell commands until you choose Proceed or Cancel, has no packages to install, no environment variables and no configuration.

It does call tools that are already on the machine, so `bash`, `git`, `find` and `du` have to be on your `PATH`. For database migrations it also needs the project's own tool, because that is how it lists what is pending. An example of such a command is:

```bash
python3 manage.py showmigrations
```